**`injection_location` flags**

`injection_location` is the field on a Claude Managed Agents vault credential that controls where a placeholder may be swapped for the real secret at egress. It has two flags, `header` and `body`:

```
injection_location: {header: true, body: false}
```

No query-string option exists, so a key in `?api_key=...` is never substituted. APIs that only accept query-param auth can't use environment variable credentials. In Anthropic's road trip planner quickstart, if the agent falls back to the National Park Service's `?api_key=` form, the request carries the placeholder.